Plaid is a network that connects apps to banks, and it is how Personal Finance in Claude (beta, US only, on Pro, Max, and Ultra plans) reaches a user's accounts. The bank sign-in happens through Plaid, so Claude doesn't ask for or see the bank password. By connecting Plaid, the user gives permission to share certain data with Claude. Unlinking a bank makes Claude stop reading it, and the user can also disconnect Claude at my.plaid.com.